Turning an async Rust method into something an LLM can call through the Model Context Protocol (MCP) takes an annotation from the `rmcp` crate. The example weather server gives each tool a description and a result type `T`, passed to `schema_for_output::<T>()` to produce the output schema. Both go inside the `#[tool]` attribute placed directly above the method. The alerts tool uses `Vec<Alert>` for `T`, and the `get_forecast` method uses `Forecast`:

```rust
#[tool(
    description = "Get weather forecast for a location.",
    output_schema = schema_for_output::<Forecast>()
)]
```